**Who can change how long Claude keeps an organization's data**

A marketing team manager at a retail company wants her group's old campaign brainstorms in Claude to disappear after a few months. She uses the company's Claude account daily but holds an ordinary role in it, and she wonders whether she can arrange this herself.

The feature she needs is custom data retention controls, which manage how long Claude stores an organization's conversation and project data. Two conditions apply. First, the feature is available to Claude Enterprise plan customers. Second, setting custom retention periods for the organization requires either the Primary Owner role or the Owner role.

If her company is on the Enterprise plan, her next step is to ask a Primary Owner or Owner, who can log in, choose a period of 30 days or more, and save it. Saving immediately and permanently deletes data outside the new period.